**`server-side-fallback-2026-07-01` and `server-side-fallback-2026-06-01`: how each reads `null`**

These two betas of Claude API server-side fallback, which reruns a refused request on another model, treat a fallback entry's `speed: null` differently.

| Beta | Effect of `speed: null` |
| --- | --- |
| `server-side-fallback-2026-07-01` | The attempt runs at standard speed |
| `server-side-fallback-2026-06-01` | Counts as not set |

"Not set" means that a fast mode request's attempt runs fast where fast mode is available and has room, and standard otherwise.